**Q: I came across something called Financial Advisors on the Claude marketplace. What is it?**

Financial Advisors is a plugin listed on the Claude marketplace at claude.com/marketplace/plugins/financial-advisors. Its listing describes it in one line: "Prep for client meetings, handle follow-up, and pull briefs together from the tools you already use." The work it covers is therefore an advisor's preparation before a client meeting, the follow-up afterward, and written briefs, all drawn from the advisor's existing tools. According to the listing, the plugin works with both Claude and Claude Code.